**Q: Does the orchestrator in a Claude Code self-hosted environment go through the self-hosted Agent Proxy like the runners do?**

It doesn't. The orchestrator, the optional component that starts on-demand runners, polls Anthropic directly even when the environment has a self-hosted Agent Proxy (public beta).

Runners behave differently: by default a runner registers and polls through the proxy, and Claude Code on the runner sends the session's requests to the proxy, Anthropic API calls included. So the two components take different routes. The advice to limit an egress rule to the proxy is about runners, while the orchestrator's polling goes from the orchestrator straight to Anthropic.